An organization-wide notice from Anthropic is recognizable by a list with nothing in it. In Enterprise Frontier Safeguards (beta), a Safety Notice that is about your organization overall, and not about particular Safety Cases, shows:

```json
"case_ids": []
```

One that targets specific cases puts each case's `id` there instead. Either way, the wording itself runs to 2,000 characters at most and includes no quotation from a Transcript (the readable copy of a message under review). That wording is in the `message` field.